**Claude Platform on AWS: creating a memory store**

Claude Platform on AWS serves the beta Create a Memory Store endpoint, which makes a named container for agent memories, at a regional `aws-external-anthropic` host. The curl request is signed with SigV4 using AWS credentials. Along with `anthropic-version` and `anthropic-beta`, it sends the session token in `x-amz-security-token` and the workspace in `anthropic-workspace-id`.

```bash
curl https://aws-external-anthropic.$AWS_REGION.api.aws/v1/memory_stores \
    -H 'Content-Type: application/json' \
    -H 'anthropic-version: 2026-10-21' \
    -H 'anthropic-beta: agent-memory-2026-07-22' \
    --aws-sigv4 "aws:amz:$AWS_REGION:aws-external-anthropic" \
    --user "$AWS_ACCESS_KEY_ID:$AWS_SECRET_ACCESS_KEY" \
    -H "x-amz-security-token: $AWS_SESSION_TOKEN" \
    -H "anthropic-workspace-id: $ANTHROPIC_AWS_WORKSPACE_ID" \
    -d '{"name": "x"}'
```